`aws_account_id` tells the Anthropic Terraform provider which AWS account its credentials must belong to. With `platform = "aws"` (Claude Platform on AWS) or `platform = "bedrock"` (Claude Managed Agents on Amazon Bedrock), the provider stops if the AWS credentials come from any other account. On Claude Platform on AWS, a matching account is only part of the requirement: the credentials also need the permissions in that platform's documented IAM policies.